A Claude connector links a service, such as Spotify or AllTrails, to Claude. Its reach is not limited to the chat in which it was set up: Anthropic's Claude changelog states, "Once you connect a service, it's available in every conversation." The condition is that the user has connected the service first.